`anthropic-organization-id` names an organization by its ID. It is a response header, meaning that the Claude API sends it back and the caller reads it. Anthropic added it to all API responses on February 10, 2025. The value is the organization ID associated with the API key used in the request, so the key that made the call determines what the header contains.